Anthropic's customer-support plugin includes a customer-escalation skill, which prepares support issues for engineering, product or leadership and also says when an escalation can be de-escalated. One of its triggers is that the issue resolves itself. The skill attaches a condition to that case in parentheses: "but still document root cause." A problem that has cleared up on its own can therefore be de-escalated, while its cause still gets written down.